**Q: Is there a snippet I can drop into my hand-written Python loop so server-side tools on the Claude API finish when they pause?**

Server-side tools such as web search return `stop_reason: "pause_turn"` when the server's loop hits its iteration limit. Place this block right after every request, before any other `stop_reason` check:

```python
for _ in range(5):
    if response.stop_reason != "pause_turn":
        break
    messages.append({"role": "assistant", "content": response.content})
    response = client.messages.create(
        model="claude-opus-5-6", max_tokens=16000, messages=messages, tools=tools
    )
if response.stop_reason == "pause_turn":
    raise RuntimeError("giving up: turn still paused after 5 resumes")
```

It resumes up to five times and exits early on any other stop reason. A turn that remains paused raises a `RuntimeError`. Once a response has a `container`, add the last `container.id` as `container` to the call.